Can content passed to Claude as citable retrieved passages fall under zero data retention? It's eligible, though not without limits, because Covered Models are subject to restrictions. This status belongs to search results on Claude Platform, the stable feature in which text blocks are wrapped in a `search_result` block and sent in a user message or a tool result. The endpoint it's tied to is `/v1/messages` with a `search_results` source.